# Reviewing the instructions for a Claude scheduled task

Dana has a Pro plan and wants Claude to run a weekly scheduled task, a job it repeats on a cadence. She plans to use the Manual approval mode, which appears as **Manually approve** when the message box shows **Chat** and **Cowork**. Her first draft reads:

> *Every Monday at 9 AM, check the two competitor blogs I follow, add my spending from my linked bank accounts, and write it up like last time.*

**Problem 1: it relies on memory.** Each run of a scheduled task starts fresh, so "like last time" and "the blogs I follow" give a run nothing to go on. Whatever the task needs belongs in its instructions.

**Problem 2: the pages have no addresses.** In Manual, a scheduled run can fetch a web page only if the address appears in the instructions or comes from a search or an earlier fetch. The October 27 changelog reported this rule. Writing both addresses into the prompt meets the first condition directly.

**Problem 3: the spending request can't be met.** Dana linked those accounts through Personal Finance in Claude, and scheduled tasks can't use them. That clause has to come out.

Her revision:

> *Every Monday at 9 AM, fetch https://example.com/blog and https://example.org/news. List each post from the past seven days with its title and a two-sentence summary, grouped by site. Finish with three bullet points on common themes.*

The new version states the pages, the time window, and the format. It also only reads and summarizes, which suits a job that runs unattended. Tasks that access sensitive files, send messages on your behalf, make purchases, or take other hard-to-undo actions shouldn't be scheduled.